The Messages API is the part of the Claude API that sends messages to Claude for conversational interactions. It is called with this method and path on the base URL `https://api.anthropic.com`:

```
POST /v1/messages
```

A chat feature that passes a user's question to a Claude model is an example of a conversational interaction handled by this endpoint. The Messages API is not among the Claude API's beta APIs.